# Code review: handling blocked tool calls in a Managed Agents client

This Python function handles events parsed from the JSON of the List Events endpoint (`GET /v1/sessions/{session_id}/events`) in the Claude API's Managed Agents beta. `handle_call` is the application's own function.

```python
def on_event(event):
    if event["type"] == "session.status_idle":
        for event_id in event["stop_reason"]["event_ids"]:
            handle_call(event_id)
```

**The stop reason is never checked.** `stop_reason.type` can be `end_turn`, `requires_action`, `retries_exhausted`, `budget_reached` or `refusal`. The `event_ids` array belongs to `requires_action`, which means that the agent is blocked on user-input events such as a tool confirmation or a custom tool result. The other four reasons would raise a `KeyError` here.

**Calls can run twice.** Resolving every listed id moves the session back to running. Resolving only some of them produces another `session.status_idle` event with the remainder, so several idle events can name the same id. Each call must be executed only once.

**The list is not fixed when `async_tools` is enabled.** Such a session can return to running after only some ids are resolved, after an accepted `user.message`, or with no client input at all. The next idle event can then list other ids. The handler should read each idle event afresh and remember what it has already executed.

```python
handled = set()

def on_event(event):
    if event["type"] != "session.status_idle":
        return
    reason = event["stop_reason"]
    if reason["type"] != "requires_action":
        return
    for event_id in reason["event_ids"]:
        if event_id in handled:
            continue
        handled.add(event_id)
        handle_call(event_id)
```